**Custom tools or MCP servers: two ways to extend an agent in Claude Managed Agents**

Besides its prebuilt tools, an agent in Claude Managed Agents can gain abilities in two ways, which differ in who runs the call.

A *custom tool* runs in your application. You describe it in the agent's `tools` array with `"type": "custom"`, a `name`, a `description`, a JSON Schema under `input_schema`, and a `permission_policy`. A name that starts with `mcp__` or `ant__`, or that matches a built-in agent tool such as `bash` or `grep`, is rejected with a 400.

An *MCP server* (Model Context Protocol) exposes standardized third-party capabilities, such as Asana, GitHub or Linear, and Anthropic's orchestration layer runs those calls. Each server is declared in `mcp_servers` with three required fields: `type` (the value `"url"`), a unique `name`, and the `url` of its Streamable HTTP endpoint. An `mcp_toolset` entry grants access by repeating that name in `mcp_server_name`.

```json
{
  "mcp_servers": [
    { "type": "url", "name": "linear", "url": "https://mcp.linear.app/mcp" }
  ],
  "tools": [
    { "type": "mcp_toolset", "mcp_server_name": "linear" },
    {
      "type": "custom",
      "name": "check_stock",
      "description": "Return the units in stock for a product code. Changes nothing.",
      "input_schema": {
        "type": "object",
        "properties": { "sku": { "type": "string" } },
        "required": ["sku"]
      },
      "permission_policy": { "type": "auto" }
    }
  ]
}
```

No token appears in this definition, and `mcp_servers` offers no field that could hold one. The OAuth credentials for Linear belong in a vault, a store of credentials that Anthropic manages on your behalf, and you attach it through `vault_ids` when creating a session. Every MCP credential in a vault is tied to a single server URL, and the URL is what Anthropic uses to pair credential and server. Because of this split, the agent definition can be reused without carrying secrets.